A Slack administrator at a logistics firm hears that team leads can suddenly configure Claude in fewer channels than last week. She wants to know whether someone changed their role's channel list.

The Compliance API activity feed has an event for this. The `ccr_role_channel_assignment_updated` activity is emitted when an organization owner or admin sets or replaces the list of Slack channels that holders of an RBAC (role-based access control) role may configure for Claude in Slack.

```
GET /v1/compliance/activities?activity_types[]=ccr_role_channel_assignment_updated
```

Each result gives `role_id`, the tagged ID of the role whose assignment was written. It also gives two numbers: `previous_channel_count` is how many channels were assigned before the write, and `channel_count` is how many are assigned after it. If `previous_channel_count` is 12 and `channel_count` is 5, the role ended up with seven fewer channels.